A developer at a property rental agency must get a tenancy application filled in automatically, and he also prefers JavaScript to Python. He opens `skills/pdf/SKILL.md`, the main file of the `pdf` skill in Anthropic's anthropics/skills repository, and wants to know where his two needs are handled.

The file is titled "PDF Processing Guide", and its scope is the essential PDF operations, done with Python libraries and command-line tools. Anything beyond that is delegated to two companion files. REFERENCE.md is where the guide sends readers for advanced features, JavaScript libraries and detailed examples. FORMS.md is for form filling: the guide says, "If you need to fill out a PDF form, read FORMS.md and follow its instructions." So the tenancy application calls for FORMS.md, and the JavaScript question is answered in REFERENCE.md.